Asked for five to ten test prompts on the spot, a developer will usually produce cases skewed toward the salient rather than the frequent. An eval for a Claude-powered application built only from those prompts would carry that skew. They are still useful as material to build on, with further inputs added around them. The `/claude-api build-eval` workflow therefore treats hand-written examples as a seed, not as the complete eval set.